**Q: I have a Python function that I want Claude to be able to call through my MCP server. How do I turn it into a tool, and where do I list its inputs?**

In version 1 of the MCP Python SDK, which uses the `FastMCP` server class, you place `@mcp.tool(...)` directly above the function. The decorator carries the tool's name and description. There is no separate list of inputs, because the function's own parameters define the required arguments.

```python
from mcp.server.fastmcp import FastMCP
from pydantic import Field

mcp = FastMCP("DocumentMCP", log_level="ERROR")
docs = {"report.pdf": "The report details the state of a 20m condenser tower."}

@mcp.tool(
    name="read_doc_contents",
    description="Read the contents of a document and return it as a string."
)
def read_document(
    doc_id: str = Field(description="Id of the document to read")
):
    if doc_id not in docs:
        raise ValueError(f"Doc with id {doc_id} not found")
    return docs[doc_id]
```

Here the tool has one argument, `doc_id`. Version 2 renamed `FastMCP` to `MCPServer`, so this import needs version 1.